Only 0.004 in on the diameter separates the part from its bar stock in the sample estimate of Anthropic's claude-for-manufacturing geometry estimate contract. A 2.000 x 1.250 in section grows to 2.100 x 1.350 in after a 0.050 in cleanup allowance per side, giving a 2.496 in diagonal inside 2.5 in round bar. The fit is marginal, so the estimate says `fits: true` and adds a `flag` warning that bar at the low end of its size tolerance will not clean up. These values belong to the stock's `fit_check` object.